**Status is `active` and `error` is `null`, so I can mark the key as healthy on my dashboard, right?**

Not from that alone. In Google-managed data controls, the beta Claude API settings for Claude on Google Cloud's Agent Platform, a `null` `error` on an `active` customer-managed encryption key (CMEK) status means only that the region has no refusal to report. It does not mean the key works. When set, `error` explains why Google Cloud KMS refused the region's latest use of the key. Two RFC 3339 timestamps add context: `last_checked_at` is when the region last received a successful answer from KMS for the key, or `null` if there is none to report, and `validated_at` is when the status last became `active`.